Working out what someone can actually do gets hard when they belong to several groups whose custom roles grant different capabilities. Claude Enterprise plans offer a merged picture for this case, covering capabilities, admin permissions and connectors and naming the role behind each grant. It is available for a group as well as for a member with the "Custom" role and a group-assigned custom role. From the row's "⋮" menu in Organization settings > Members or Organization settings > Groups, an admin selects "View effective role."